**Huh, the error from my Claude Java SDK structured outputs call had the model's entire JSON reply in it. Is that intentional?**

Yes. When an error occurs while the Claude Java SDK is converting a JSON response into an instance of your Java class, the error message includes that JSON response. It is there to help you diagnose what went wrong in the conversion.

The side effect is that anything in the response travels with the error text, so writing the message to a log also writes the response there. If your JSON responses might contain sensitive information, avoid logging the message directly, or make sure you redact the sensitive details from it before it is recorded.